Verses from a greeting-card generator felt too alike, so its developer turned up the randomness setting years ago. He also capped reasoning at a fixed token count and made the model call a "save card" function every time. The app runs on Claude Sonnet 4.5 and is moving to Claude Sonnet 5.6, where all three settings return errors.

The fixes are the same from Claude Sonnet 4.6, Claude Sonnet 4.5, Claude Sonnet 4 and Claude Haiku 4.5. Sampling parameters such as `temperature` are removed. Forced tool use becomes `auto` with strict tools. The thinking budget, which is the fixed cap, becomes an effort level:

```json
{"output_config": {"effort": "medium"}}
```

`medium` is the default on Claude Sonnet 5.6. Customers can also reopen old card drafts, and for these four starting models, stored conversations are replayed through the account that produced them.